**Word files are arriving at our Inference hooks server as `not_checked`. What causes that, and how should we respond?**

In Claude Enterprise Inference hooks, a file frame with `sensitivity_labels.type` of `not_checked` means that Anthropic either didn't read the file's Microsoft Purview labels or started a read that didn't finish. Label reads belong to the file checks beta, and whenever Anthropic pauses them, files capable of holding a label return this answer.

Your AI security server's rule must choose. Deny, and harmless files will occasionally be blocked, since a read can be skipped, run slowly, or fail. Allow, and a labeled file passes any time its read is skipped or fails, which includes a pause. Keep in mind that a file can be constructed to make the read fail.